**Deciding whether outcome evaluation is finished**

Whether a Managed Agents session will run another outcome evaluation cycle depends on the verdict of the one that just ended. Four verdicts bring evaluation to a stop: `satisfied`, `max_iterations_reached`, `failed` and `interrupted`. The verdict `needs_revision` leads into a further cycle. On the Claude API's beta session stream, a client finds the verdict, along with aggregate token usage, in `span.outcome_evaluation_end`, while the opening of each cycle is marked by `span.outcome_evaluation_start`.